# Too rigid or too lenient: two ways a grader goes wrong

A grader is the function that turns a model's output into a score. The audit checklist in the `eval-audit-and-sweep` skill (anthropics/cwc-workshops) has Claude test graders for errors in both directions.

| | Too rigid | Too lenient |
|---|---|---|
| Graders to examine | Exact-match or substring | Test-based or substring |
| Resulting error | Correct answers are failed | Wrong answers are passed |
| Typical cause | Whitespace, casing, boolean or numeric formatting (`4` vs `4.0`), markdown fences, units, thousands separators, a sentence wrapped around the answer | Checks too weak to catch wrong answers, such as three weak unit tests passed by a function that fails every edge case |
| Evidence the checklist cites | Re-audits of public benchmarks moved reported accuracies by tens of points once rigidity was relaxed | Several models' scores fell by double digits when community efforts added tests to popular code-generation benchmarks, because subtly broken solutions had been passing |
| Suggested action | Normalise both sides before comparing, or accept a small set of equivalent forms | Write a deliberately wrong but plausible answer and confirm that the grader fails it |

A related fault is drift between what the prompt requests and what the grader rewards. One form is a prompt that says "reach at least threshold X" paired with a grader that passes only results strictly above X. Another is a prompt that asks for an explanation paired with a grader that looks only at the final number. The checklist says such drift penalises models that follow instructions, and Claude looks for it by reading a few prompt/grader pairs side by side.

Wrongly failed answers also surface when Claude samples predictions marked wrong and reads them. If more than roughly one in ten look like grader errors, the grader should be fixed before any sweep across models; otherwise the sweep partly measures which model matches the grader's blind spots.